Build failures at a small software shop are triaged by a chat bot whose author wrapped each call in a catch-all: on any API error, re-send everything. Real problems now vanish into retries, and nobody sees the original error.

The bot uses message threads (Messages API beta `message-threads-2026-08-12`, model `claude-opus-5-6`), sending `thread` by hand in Python. Such code should handle only the errors it has a recovery for and re-raise the rest.

On a continue request, which sends only new messages, re-raise any `anthropic.APIStatusError` whose code is not `thread_not_found`, `thread_already_continued`, `thread_continue_in_flight` or `thread_unsupported_request`. On a create request, which sends the full conversation, only one code is handled:

```python
except anthropic.APIStatusError as e:
    if error_code(e) != "thread_unsupported_request":
        raise
    threaded = False
```

Here `error_code` returns `error.details.error_code` from the response body, and `threaded = False` makes the conversation proceed without `thread`.